**Building turn two of a support chat that consulted an advisor**

To continue a Claude API conversation in which the model asked an advisor model for guidance, the application puts everything from the previous response back into the history. All blocks in `response.content` go into `messages`, with the consultation results, typed `advisor_tool_result`, left among them. The feature is the advisor tool, which is in beta. Its requests go through `client.beta.messages.create(...)` in Python and carry this argument:

```python
betas=["advisor-tool-2026-03-01"]
```

A client that sets headers directly can send `anthropic-beta: advisor-tool-2026-03-01` instead.